A hobbyist writing a Claude Code mod has three wishes: suggest her own entries as she types, stop resending the same long preamble uncached on every model call, and block certain agents that workflows launch.

Claude Code 2.1.292 added something for each. The `prompt.autocomplete` event is one a mod hooks to add its own rows to the prompt box's autocomplete list. The `$.model.complete` call gained prompt caching: `prompt` and `system` take blocks of text, and `cache: true` on a block caches the request up to that block. She puts the unchanging preamble first and marks its last block with `cache: true`. Finally, workflow agents were added to the `agent.spawn` mod hook, with their run and index, so a mod can refuse them. Her mod can read the run and index and turn down the agents she doesn't want.